**I have both Edge and Chrome running with the Claude extension. How does Claude Code decide which one to use, and where do I check that the connection is alive?**

You decide. When more than one browser is connected through the Claude in Chrome extension and you haven't selected one, Claude asks you to pick as a browser action starts. To choose ahead of time, use this command in Claude Code:

```text
/chrome
```

`/chrome` is available at any time and handles four things: showing the connection status, managing permissions, reconnecting the extension, and choosing which connected browser to use. It therefore answers your second question too, and it's the place to go if the extension needs reconnecting.